Researching five companies amounts to five pieces of work that do not depend on one another, and checking each contract in a folder splits up the same way. Independent parts like these can proceed simultaneously, with no need to finish one before starting the next. Among the two ways of working with Claude, Claude Chat does not provide this parallel delegation; the mode that runs such parts together is Claude Cowork.